**Protocol version 2025-11-25 and top-level output schemas**

Model Context Protocol (MCP) clients that use protocol version 2025-11-25 or earlier accept only an object at the top level of a tool's output schema, the declaration of the data shape that the tool returns. The example weather server for the TypeScript MCP SDK (2.0.0 or higher) accounts for this limit in its `get_alerts` tool. The list of alerts sits under an `alerts` key inside a zod object, and a bare array is avoided:

```typescript
const alertsOutputSchema = z.object({
  alerts: z.array(
    z.object({
      event: z.string(),
      // other alert fields
    }),
  ),
});
```